A chief operating officer at a regional logistics company has watched two teams use Claude well and now wants it in every department, but nobody in-house has led a rollout of that size. The service partners page of the Claude Marketplace, at claude.com/marketplace/service-partners, is meant for this case. It invites organizations to "bring in certified experts to roll Claude out across your entire organization." The "All partners" directory on that page shows 420 partners, and each listing carries a tier label such as Global Premier, Preferred or Select, along with a short description of the firm. The officer can read those descriptions and build a shortlist of firms whose tier and stated focus match the company's plans.